**Decommissioning checklist question: after we tear down the EFS stack, what's left in our AWS account?**

The bucket, its bucket policy, its lifecycle rules and the KMS key all stay. In the Enterprise Frontier Safeguards (EFS) CloudFormation template, the key and the bucket are both declared with:

```yaml
DeletionPolicy: RetainExceptOnCreate
UpdateReplacePolicy: Retain
```

What deleting the stack does end is Anthropic's access to the bucket. Read "Stop using your bucket" in Anthropic's EFS documentation first, then delete the stack. Retained data is not cleaned up for you: it remains in the bucket until you delete it, so put that on the checklist as a separate step if you want it gone.